Nothing has to be written to disk when the data for a Claude Files API upload is already held in a PHP variable, for instance a product description built from database rows. Give the content a file name and a content type, then upload it directly. The Anthropic PHP SDK, version 0.43.0 or later with no beta header, bundles those three pieces through `FileParam::fromString()`.

```php
use Anthropic\Core\FileParam;

$content = "Product description assembled at run time.";

$file = $client->files->upload(
    file: FileParam::fromString($content, 'name.txt', contentType: 'text/plain'),
);
```